Three per-minute quantities can be capped for a single workspace on Claude Platform: requests, input tokens and output tokens. A development workspace, for instance, can be given lower values than a production one. In the Claude Console the controls are at `platform.claude.com/spending/rate-limits`, where the **Workspace** dropdown menu chooses the workspace and **Edit** appears beside a model. The values entered there are the workspace's rate limits.